**List Compliance Role Permissions (Claude Compliance API)**

List Compliance Role Permissions is an endpoint of the Claude Compliance API. It is called with the GET method and returns the permissions granted by a role in an organization. The path carries two parameters: `org_uuid` identifies the organization, and `role_id` identifies the role whose permissions are listed.

```
GET /v1/compliance/organizations/{org_uuid}/roles/{role_id}/permissions
```